**A follow-up task that builds on your branch**

Liam started Claude Code in his main project folder, and the session later moved into a linked worktree, a separate git checkout, on the branch `search-filters`. He wants a duplicate conversation to add tests on top of that work.

He runs `/fork add tests for the search filters`, which copies the conversation into a background session in agent view (research preview). Because his session moved into its worktree after it started, the copy starts back where the session was before the move. Unless it edits in place, it makes its code changes in a worktree of its own there. Since his worktree is checked out on a branch and the task builds on his work, the copy is told to base its new branch on his. The confirmation ends with `runs in the origin tree`.